Choosing between compaction and tool-result clearing in a beta Claude API request comes down to which field is filled on an entry of `ContextManagement.Edits`. With the Anthropic Go SDK, the field receives a pointer, hence the `&`:

```go
// clear old tool results (beta context-management-2025-06-27)
{OfClearToolUses20250919: &anthropic.BetaClearToolUses20250919EditParam{ /* ... */ }},

// compact (beta compact-2026-01-12)
{OfCompact20260112: &anthropic.BetaCompact20260112EditParam{}},
```

The edit struct is never placed in the slice bare. Each entry is the wrapper type `anthropic.BetaContextManagementConfigEditUnionParam`.